Subtitles for a film archive are drafted by a script that calls Claude through the Messages API many times per reel. Its author has heard that Claude Platform can stop a job at a fixed dollar amount and is looking for where that setting goes in a Messages request.

It has no place there. The dollar ceiling is a session budget, a beta feature of Claude Managed Agents, and it is not available on the Messages API. The option for Messages API code is task budgets, which are counted in tokens and are advisory: the model uses them to regulate itself within one agentic loop.

If the archive needs a platform-enforced stop in dollars, the job has to run as a Managed Agents session created with a `budget`, using the beta header `managed-agents-2026-04-01`.